`egress.mode` has no effect on model calls or MCP server connections in self-hosted Claude Managed Agents on Kubernetes. Your server makes both, while this `cma-values.yaml` setting restricts only traffic that the sandbox itself sends. Agents therefore keep their model and their MCP servers in `closed`, `gateway` and `publicInternet` alike. Those two channels also remain ways for an agent to send data.